**How are drafts handled when I don't know the answer yet, or when it's a job I can't take?**

Anthropic's Small Business plugin covers both cases in its inbox-manager skill. When a question can't be answered yet, Claude says so in a holding reply, on the view that an honest holding reply beats a confident wrong one. The skill's sample says, "Need to check the unit specs before I answer that properly. Back to you tomorrow."

Declining calls for a short, honest reply with a referral when one is possible, since small markets remember both the no and the referral:

```
Hi Pete,
Commercial refrigeration isn't something we're certified for. Basin Cooling
handles it — ask for Teri.
Thanks, Ray
```